Color contrast ratios, touch target sizes, text readability and alternative text for images are the four items that close a design review in Anthropic's Design plugin, under the name Accessibility. Just before them comes a check on whether the design system is followed, whether spacing, colors and typography match throughout, and whether similar elements behave alike, which is called Consistency. Both checks belong to the framework of the design-critique skill in the repository anthropics/knowledge-work-plugins.